**Which Claude Platform product lets a top-tier model farm subtasks out to lower-cost ones, and is it generally a win?**

Use multiagent orchestration in Claude Managed Agents. You configure an orchestrator agent, which runs the loop and delegates bulk work, plus the subagents it can call, and each of them gets its own model.

The win is narrow. In Anthropic's measurements, delegation came out ahead in only two situations. One was work larger than one context window, measured on an internal defect-search benchmark. The other was routine work with a long cost tail, measured on an easy slice of BrowseComp with earlier models. Identify which of those two shapes your job has before you build, and measure it on your own tasks.